**Passing the work secret into a per-session container**

The worker inside a per-session container for self-hosted Claude Managed Agents needs the work item's secret, and the script that launches the container has to supply it. The secret arrives in the work-item JSON on the script's stdin, where `jq` can read it:

```bash
#!/bin/bash
# spawn.sh
ANTHROPIC_WORK_SECRET="$(jq -r '.secret // empty')"
export ANTHROPIC_WORK_SECRET
exec docker run --rm \
  -e ANTHROPIC_SESSION_ID -e ANTHROPIC_WORK_ID -e ANTHROPIC_ENVIRONMENT_ID \
  -e ANTHROPIC_BASE_URL -e ANTHROPIC_WORK_SECRET \
  my-sdk-worker-image
```

The extraction is necessary because the command that invokes the script for each claimed item, `ant beta:worker poll --on-work`, leaves `ANTHROPIC_WORK_SECRET` unset.